Kenji runs rising-load tests against a staging MCP server that colleagues also use. Once responses get too slow he has his answer, and he has been watching the terminal to cancel by hand before heavier levels arrive.

The MCP Inspector's `--load-stop-on-breach` automates that. A stepped run judges thresholds (limits such as `--load-max-p99`) stage by stage, and this flag ends the run at the first stage that breaches one, with `stoppedEarly.reason` set to `threshold_breached`. It needs a threshold to be set:

```bash
mcp-inspector --cli <server> --method tools/call --tool-name search \
  --tool-arg query=mcp --load --load-steps 10,25,50,100 \
  --load-max-p99 250 --load-stop-on-breach
```

Without the flag every stage runs, and the run still exits `10` if any stage breached. The breach message names the first stage that breached. Any other early stop also ends the whole run rather than only the current stage.